**My Claude app outputs slide decks, charts and some JSON. Will the eval viewer show the pptx slides inline like the charts?**

No, a pptx shows up as a download chip. The full report viewer in the `/claude-api hillclimb` workflow handles an attachment according to its `kind`:

| `kind` | Display |
|---|---|
| `image`, `svg` | inline |
| `html` | sandboxed scrollable iframe |
| `pdf` | the browser's native viewer |
| `json`, `text` | a `<pre>` block |
| anything else (`file`: docx, pptx, ...) | download chip |

Each of the rendered kinds comes with a Hide/Show toggle. Your charts appear inline if you attach them as `image` or `svg`, the JSON appears as preformatted text, and reviewers download the decks to open them.